**Worked Example: Running claude-automation-recommender on a Next.js App**

Suppose a repository contains a Next.js frontend built on React, a Supabase backend and Stripe payments. The claude-automation-recommender skill, in Anthropic's claude-code-setup plugin, would begin its codebase analysis by listing package.json, pyproject.toml, Cargo.toml, go.mod and pom.xml to detect the project type. It checks `.claude/` and `CLAUDE.md` for existing Claude Code config, lists src/, app/, lib/, tests/, components/, pages/ and api/, and filters the dependencies:

```bash
cat package.json 2>/dev/null | grep -E '"(react|vue|angular|next|express|fastapi|django|prisma|supabase|convex|stripe)"'
```

Each finding feeds a recommendation. The language and framework inform hooks and MCP servers, which are Claude Code's external tool integrations. Next.js and React count as a frontend stack, as Vue and Angular would, and suggest frontend skills and Playwright MCP, recommended for browser automation and testing when the frontend has UI testing needs. React is also a popular library, like Express, which points to context7 for live documentation lookup; Stripe, as an external API alongside OpenAI and AWS SDKs, points to context7 too. A backend on Express, FastAPI or Django would have informed API documentation tools.

Supabase leads to Supabase MCP for direct database operations. Had the app used Convex, the match would be Convex MCP, which introspects live deployments, runs queries and mutations, and manages env vars and logs. PostgreSQL or MySQL would call for a Database MCP with query and schema tools.

These built-in mappings are common patterns only. The skill instructs Claude to use web search for recommendations specific to this project's tools, frameworks and libraries, and to close by noting that more recommendations are available for any category.